Regan Marshall, IT Manager at the nonprofit YMCA South Australia, described a change in how the organization framed one of its Claude tasks, the handling of Children's Services risk assessments. "The reframing of the task from writing a risk assessment with AI to writing feedback on a risk assessment was a significant moment for me," Marshall said in Anthropic's case study of the organization. According to Marshall, that moment shifted Marshall's perspective toward making AI work "more human-focused rather than result-focused."